# Planning memo: placing Claude Mythos workloads that need compaction

**To:** teams running long conversations on Claude Mythos models
**Subject:** where compaction (beta) is listed for each version

Compaction replaces older context with a summary so that a long task can keep going. Support for the Mythos family changes from one platform to the next, so confirm the exact version before choosing a host. This memo covers five platforms.

| Platform | Mythos versions listed | Products |
| --- | --- | --- |
| Claude API | 5.2, 5.1, 5, Preview | Messages API, Managed Agents |
| Claude Models on Google Cloud (Anthropic managed) | 5.2, 5.1, 5 | Messages API, Managed Agents |
| Amazon Bedrock | 5.1, 5 | Messages API |
| Amazon Bedrock (bedrock-runtime) | 5.2, 5.1 | Messages API |
| Claude Platform on AWS | none | not applicable |

**Consequences**

- Claude Mythos Preview is listed for compaction on the Claude API and nowhere else.
- Between the two Bedrock offerings, Claude Mythos 5.1 is the shared version. Mythos 5 is listed only on Amazon Bedrock, and Mythos 5.2 only on bedrock-runtime.

**Other models on Bedrock.** A team that switches families should know that bedrock-runtime lists Claude Opus 5.6, 5.5, 5, 4.8, 4.7 and 4.6; Sonnet 5.6, 5.5, 5 and 4.6; Haiku 5.5; and Fable 5.2, 5.1 and 5. Amazon Bedrock lists fewer: Opus 5.5, 5, 4.8 and 4.7; Sonnet 5.5 and 5; Haiku 5.5; and Fable 5.1 and 5. It omits Opus 5.6, Opus 4.6, Sonnet 5.6, Sonnet 4.6 and Fable 5.2.

**Other models on the Claude API.** Both products there list the same Opus, Sonnet and Fable versions as bedrock-runtime, along with Haiku 5.5. Managed Agents adds Claude Haiku 4.5.